**Avoiding a repeat connection check for a registered Claude Tag gateway**

Re-entering an already registered address in Claude Tag's **Connect a gateway** dialog does get you to the bundle step, at a cost. Unless the check is skipped, the console runs the connection check again, uses up a run against the check limit, and doesn't update the result it has stored. The direct way to put that gateway, your service in front of internal systems, into a bundle is from its own row in the **Gateways** table. Click **Add to bundle** there, or **Add to another bundle** if it already belongs to one.